Web fetch is a Claude chat feature that retrieves content directly from web pages when the user provides specific URLs. It gives Claude the full content of articles, blog posts and other pages to access and analyze. Web fetch is available when "Web search" is toggled on, with a model that supports web search, such as Opus 5.5 or Haiku 4.5. On free Claude accounts, fetching a long article for analysis or summary can consume a significant portion of the usage limit.